On models newer than Opus 4.7, Sonnet 4.6, and Haiku 4.5, Claude follows multi-step work without needing a written checklist. Checklist tooling also has a cost, since its tool definitions and reminders occupy context. For these reasons Claude Code, when running such a model outside a background or cloud session, waits for you to opt in before it provides the task-tracking tools: `TaskCreate`, `TaskGet`, `TaskUpdate`, and `TaskList`, or `TodoWrite` as their replacement.